Getting ready for a sales call often means digging through a CRM (customer relationship management) system by hand, trying to recall which earlier deals looked like the one now on the table. That manual search can be handed to Claude. Once the CRM is connected, the rep describes the deal in progress and what they hope to learn, and Claude finds similar opportunities and works through them in seconds, surfacing the patterns relevant to the upcoming conversation.